A platform administrator's OpenTelemetry collector requires a token, and he has been trying to supply it through the `otlpHeadersHelper` and `otlpAuthMode` keys. Claude for Government does not deliver those two keys. The credential belongs in **Telemetry headers**, a setting on the admin portal's **Config** page that holds headers each product sends with every telemetry request. It applies to all products and has no headers by default. He adds an Authorization header carrying the collector's token.

The choice of token matters. Each member's app receives these headers and sends its telemetry directly to the collector, so the credential ends up on members' devices. He should use a credential that can only send data to the collector, and not one that grants anything broader.